**Q: My plan is to put `cache_control` on every document and every tool result in a long Claude API agent transcript. Any limit?**

There is one: a single Claude API request can carry at most 4 `cache_control` breakpoints, so marking every block won't work. You also don't need that many, since prompt caching matches on the prefix and one breakpoint covers all the content rendered before it.

The block types you named are valid places, though. A breakpoint can go on any content block: system text blocks, tool definitions, and message content blocks of type `text`, `image`, `tool_use`, `tool_result` or `document`. Spend your four at stability boundaries, for instance the last system block and the last content block of the most recently appended turn.